Extracting fields from unstructured text into schema-matching JSON works with Haiku and Sonnet models on Claude Platform. For Haiku, the supported IDs are `claude-haiku-4-5-20251001` and `claude-haiku-5-5`. For Sonnet, they are `claude-sonnet-4-6`, `claude-sonnet-5`, `claude-sonnet-5-5` and `claude-sonnet-5-6`. With any of those models, a JSON schema included in the request determines the shape of the response, through the stable feature called structured outputs.